Ines leads a small web team and wants a stronger model involved at a point that she picks herself, such as planning or one specific piece of work. She has been trying to get that from the second-opinion feature she turned on in Claude Code.

That feature, the deprecated advisor tool, does not offer this kind of control. The advisor always receives the full conversation, including every tool call and result, and Claude controls when calls happen. For more control or a different configuration, Claude Code has two alternatives that suit her better:

- **Subagents** with `model` set run the stronger model for an entire delegated subtask, and Ines can invoke the subagent herself.
- **`opusplan`** runs the stronger model during plan mode, within `opusplan` limits, then switches to Sonnet for execution. It starts when she enters plan mode.